To hand tool output back to Claude Opus 5.6 in Python while keeping any thinking blocks, make one `tool_result` for each `tool_use` block, copying the block's `id` into `tool_use_id`. Then replay the conversation as three messages, leaving the model, thinking settings and tools as they were. The Anthropic SDK method for this follow-up is `client.messages.create`. Here `first` is the earlier response and `tools` is the tool list it used.

```python
results = [
    {"type": "tool_result", "tool_use_id": b.id, "content": "Current temperature: 72°F"}
    for b in first.content
    if b.type == "tool_use"
]

second = client.messages.create(
    model="claude-opus-5-6",
    max_tokens=16000,
    thinking={"type": "adaptive", "display": "summarized"},
    tools=tools,
    messages=[
        {"role": "user", "content": "How warm is it in Rome?"},
        {"role": "assistant", "content": first.content},
        {"role": "user", "content": results},
    ],
)
```